**Don't parse structured output blindly on Claude Opus 5.6**

Passing a response straight to a JSON parser, or running a strict tool call without inspection, assumes the output fits the schema. With Claude Opus 5.6 that assumption occasionally fails, whether the request uses structured outputs or strict tool use. Amazon Bedrock reports the mismatch as an error. Otherwise, the signal to look for is the stop reason, so add a check and a failure path ahead of parsing or tool execution. The value to test for, which Claude Opus 5.5 doesn't produce, is `schema_enforcement_failed`.